Ravi maintains a tool for a stock-photo service and needs users to scroll through hundreds of thumbnails and choose one in the middle of a request. A simple form with a few fields won't hold that. In the mcp-server-dev plugin, the `build-mcp-server` skill first offers elicitation, where the server sends a flat JSON schema and the host renders a native form with no UI code. The skill tells Claude to move past it and recommend an MCP app, a Model Context Protocol server with interactive widgets shown in chat, when elicitation's flat-form constraints don't fit. The triggers it names are a custom layout, large searchable lists, visual content and live updates. Ravi's case involves both a large list and visual content, so Claude is instructed to hand the work off to the `build-mcp-app` skill.